# Questions and answers: which models and platforms support the advisor?

The advisor lets a faster executor model consult a more capable advisor model in the middle of a generation. These answers cover where it runs.

**Is it generally available?**
No. The advisor tool is a beta feature limited to select models. Three platforms offer that beta: the Claude API, Claude Platform on AWS, and Claude Models on Google Cloud (Anthropic managed).

**Does the Claude API support different models for the Messages API and for Managed Agents?**
The two share one list, and both are in beta. By family:

- Fable: 5.2, 5.1 and 5
- Mythos: 5.2, 5.1, 5 and Claude Mythos Preview
- Opus: 5.6, 5.5, 5, 4.8, 4.7 and 4.6
- Sonnet: 5.6, 5.5, 5 and 4.6
- Haiku: 5.5 and 4.5

**What changes on Claude Platform on AWS?**
The Mythos family drops out. AWS has the beta for both the Messages API and Managed Agents with Claude Fable 5.2, 5.1 and 5; Claude Opus 5.6, 5.5, 5, 4.8, 4.7 and 4.6; Claude Sonnet 5.6, 5.5, 5 and 4.6; and Claude Haiku 5.5 and 4.5. Claude Mythos 5.2, Mythos 5.1, Mythos 5 and Mythos Preview are listed for the Claude API but not for AWS.

**Can any two listed models be paired in a Messages API request?**
No. The executor (the top-level `model` field) and the advisor (the `model` field inside the tool definition) must form a valid pair, or the API returns a `400 invalid_request_error` that names the pair. In general, the advisor must be at least as capable as both the executor and Claude Sonnet 4.6.